**Migrating to Anthropic's Go SDK v2. My tool confirmation and define-outcome event constructors still exist, but the calls no longer match. What changed?**

They lost their `type_` argument. For Claude API version `2026-10-21`, a required field with one possible value is a constant in Go, so you no longer pass it. Five beta union constructors that took other arguments as well survive without `type_`:

- `BetaManagedAgentsEventParamsOfUserToolConfirmation`
- `BetaManagedAgentsEventParamsOfUserDefineOutcome`
- `BetaManagedAgentsDeploymentInitialEventParamsOfUserDefineOutcome`
- `BetaManagedAgentsMultiagentRosterEntryParamsOfBetaManagedAgentsAgents`
- `BetaManagedAgentsMultiagentRosterEntryParamsOfBetaManagedAgentsAdvisors`

Remove that one argument from each call. The two roster constructors have a second wrinkle: the latest Go SDK version spells them without the final `s`, ending in `Agent` and `Advisor`, while older v2 versions keep it.